An application that gives Claude a small thinking allowance for easy turns and a larger one for hard turns loses prompt cache hits whenever it switches between the two. The cached messages no longer produce a read, and cached tool definitions and system prompts are at risk of missing too. Cutting the allowance has this effect just as increasing it does. The cause is the changed `budget_tokens` value, the budget of extended thinking (thinking type `"enabled"`), which is deprecated on Claude Platform.